**Q: When exactly does Claude Code decide whether an MCP server is allowed? Only at startup?**

No, it happens at more points than startup. Before Claude Code loads an MCP server, it runs three checks in a fixed order. First it merges the policy lists from settings, then it checks the denylist (`deniedMcpServers`), and last it checks the allowlist (`allowedMcpServers`). Servers that an administrator deploys through `managed-mcp.json` go through this sequence too, although some of them are exempt from the allowlist step.

The same three checks run again whenever a user reconnects a server or re-enables a disabled one in `/mcp`. In-process `type: "sdk"` servers registered by the app that started the session skip all three checks; the desktop app's connectors are handled under their own controls.